Before asking Claude to research funders or draft a report, a nonprofit should give it two things that all later tasks depend on: knowledge of where records are stored, and a written description of how the organization writes. In the Claude for Nonprofits plugin for Claude Cowork, the record map comes from the /where-things-live skill and the writing-style guide comes from the /org-voice-guide skill. Each is a one-time step, and all the remaining skills in the plugin draw on the two results.